Two minutes after an admin clicked accept, an engineer on a grant-writing assistant ran the script that looks up Anthropic's file of qualifying companies and got "not found."

The script calls `client.beta.user_profiles.eligibility_lists.list` in the Python SDK, a Claude API beta request (`platform-efs-attestation-2026-11-05`) that finds versions of the zero data retention (ZDR) eligibility list. A 404 from it has two things to check: whether the company accepted the Platform Zero Data Retention terms, and whether the credential belongs to the organization that serves its end customers (its own clients). Access can take a few minutes, so timing may explain this case. If the error continues, or the response has an empty `data` list, the Anthropic account team is the next stop.

One group should expect the 404. Companies whose end customers apply to Anthropic directly don't get the list at all.